**Reference card: typing, pasting and keys in Claude Code 2.1.280**

Claude Code 2.1.280 gave the VS Code extension six typed commands.

| Command | What it does in VS Code |
|---|---|
| `/status` | Opens the Status dialog: the session's version, account, model and server details |
| `/sandbox` | Opens the Sandbox dialog: sandbox mode, the unsandboxed fallback and excluded commands |
| `/chrome` | Opens the Claude in Chrome dialog |
| `/export` | Copies or saves the conversation as plain text |
| `/skills` | Opens the Slash commands dialog, which shows each skill's source, token estimate and on/off state |
| `/plan` | Switches to plan mode, sends a first planning prompt, or shows the session's plan |

The Sandbox and Claude in Chrome dialogs can also be opened from the panel menu, and a click in the Slash commands dialog changes a skill's state.

**Pasting into the VS Code chat box.** A paste is marked when it runs over 800 characters or over 2 line breaks, so that Claude can tell it apart from what the user typed. Invisible Unicode formatting and tag characters are stripped from pasted text, and the user sees a notice. They are also removed from anything else in the prompt before it is sent.

**Keys in fullscreen mode.** Version 2.1.260 had made `ctrl+l` / `cmd+k` clear the transcript view in fullscreen mode. Version 2.1.280 reverted that, and the keys redraw the screen again.